**The Sales plugin is optional for call prep**

The Sales plugin, which supplies the /call-prep skill in Claude Cowork, is not required for preparing a sales call. If an admin manages plugins and the Sales plugin isn't available yet, the user can skip adding it. A plain prompt asking Claude to write the prep sheet works without the plugin.